`ant beta:worker poll --on-work` can still be the poller for a self-hosted Claude Managed Agents environment whose sessions use memory stores, provided the work is split. The CLI command stays on the host, and the per-session sandbox that its script launches runs the SDK worker's `EnvironmentWorker.handle_item()` in place of the usual `ant beta:worker run --workdir <dir>` entrypoint.

```sh
ant beta:worker poll --environment-id env_... --on-work ./start-sandbox.sh
```

Memory stores also require a POSIX host, meaning Linux or macOS, with a writable `/mnt/memory`. Windows is excluded because the worker opens memory files with `O_NOFOLLOW`.